Server-side fallback is the Claude Platform option that takes a request a safety classifier refused and retries it on a different model inside the API, adding that model's events to the stream already open. Claude Haiku 5.5 doesn't support it. The counterpart, client-side fallback, does the retry in the SDK, but with Claude Haiku 5.5 it covers only part of the refusals that occur in a stream, and the covered set is listed separately for each SDK. A Claude Haiku 5.5 stream handler therefore still needs code for a stream that finishes with `stop_reason` `"refusal"`.